**Claude gift subscriptions do not stack**

Claude gift subscriptions come with a limit on redemption: it is not possible to redeem multiple gifts at one time, and redemptions cannot be stacked. A recipient who has been sent two gifts, for example, cannot redeem both together. Each gift also expires 365 days after its purchase date, which is worth tracking when more than one gift is waiting.